In the config file of a subtitle editing tool, a developer has typed `s3` as the storage kind and pasted in the number of the AWS account she logs in to daily. The bucket will actually live in a different account that the infrastructure team set aside.

Both values need correcting before she registers the bucket for customer-owned storage in Enterprise Frontier Safeguards (EFS, in beta). The Admin API identifies the bucket through `provider_config`, and every field there should be checked against its constraint before the request goes out. For Amazon S3, `type` is `aws`. `account_id` is the 12-digit ID of the AWS account that owns the bucket, written as a string:

```python
provider_config={
    "type": "aws",
    "account_id": "111122223333",
    "bucket_name": "acme-claude-retention",
    "region": "us-east-1",
}
```

She swaps in the owning account's ID, then checks `bucket_name` and `region` the same way.